**If a memory tool path starts with `/memories`, it's safe to use, right?**

**Answer:** No, the prefix alone isn't enough. Take `/memories/../../secrets.env`. It starts with `/memories`, but each `..` means "go up one folder," so it leads out of the memory folder to a file of secrets. Leaving a folder this way is called path traversal. The Claude API memory tool does no file work itself, so your code uses whatever path Claude sends. Code that follows such a path lets Claude read, change or delete files that were never notes. Check every path in every memory command before your code reads, writes or deletes a file. A `rename` command carries two paths, and both need checking.